A value missing from an extraction can be missing for different reasons, so each null is labelled `not mentioned`, `unclear` or `redacted` in the review table of clinical-note-extract, a skill in Anthropic's healthcare plugin (GitHub repository anthropics/healthcare). The skill's sample table illustrates two of these. The null `smoking_status` row has the status `redacted` and still quotes its span from the note, "tob: [REDACTED]". The null `dlco_percent_predicted` row has the status `not mentioned` and quotes no span at all.